**`API Error: 500 Internal server error`**

`API Error: 500 Internal server error` is the Claude Code message for a request that failed with a 5xx server error. The problem is on the server side and is usually temporary. On the Anthropic API, a 500 response produces this full text:

```text
API Error: 500 Internal server error. This is a server-side issue, usually temporary — try again in a moment. If it persists, check https://status.claude.com.
```

The last sentence differs on other providers.